Sofia's support tool serves many customers from one server. She turned on the option that reopens the latest conversation, and now a customer's follow-up lands in whichever conversation happened last, often someone else's.

In the Claude Agent SDK, continue always picks the most recent session in the current directory, which doesn't work when several sessions exist side by side. The `resume` option is required in that case, such as one session per user in a multi-user app, and also whenever an app must return to a session that isn't the newest. Sofia captures each customer's session ID from the `session_id` field of the result message (`ResultMessage` in Python, `SDKResultMessage` in TypeScript), stores it with that customer, and passes it to `resume` on the next `query()` call. The option is set through `ClaudeAgentOptions` in Python or `Options` in TypeScript.